**Q: Our repo lists a folder in `additionalDirectories`, yet Claude Code's write block rejects edits there. Subagent worktree edits fail too. Fix?**

Both refusals are expected. `permissions.blockWritesOutsideWorkingDirectories` refuses writes to:

- a directory that `additionalDirectories` lists only in `.claude/settings.json`, or in `.claude/settings.local.json` unless git reports that file as untracked
- the worktree of an `isolation: worktree` subagent, when it sits outside the working directories
- an `autoMemoryDirectory` named in repository settings

In each case, add a working directory: run `/add-dir <directory>`, start with `--add-dir <directory>`, or list it under `additionalDirectories` in user or managed settings. Because `/add-dir` requires an existing directory, point it at `.claude/worktrees` at the repository root for subagent worktrees.